**Choosing where Zoom Video SDK for Web assets load from**

A developer who self-hosts the assets of the Zoom Video SDK for Web supplies their full path; otherwise one of three keywords picks the location. Assets at `https://jssdk.zoomus.cn/videosdk/{version}/lib` are chosen with `'CN'`, and those at `https://dmogdx0jrul3u.cloudfront.net/videosdk/{version}/lib/` with `'CDN'`. The default location, `https://source.zoom.us/videosdk/{version}/lib/`, goes by `'Global'`. In the video-sdk skill of the partner-built Zoom plugin (Anthropic's knowledge-work-plugins repository), this choice is passed to `client.init()` as the parameter `dependentAssets`.

```javascript
await client.init('en-US', 'CDN', { patchJsMedia: true });
```